**`no such collation sequence: IDBKEY`**

`no such collation sequence: IDBKEY` is the error that the `sqlite3` command-line tool returns when `PRAGMA integrity_check` or `SELECT count(*)` is run on the Claude Office add-in's IndexedDB SQLite files on macOS. WebKit registers the `IDBKEY` collation at runtime, and the `sqlite3` CLI has no way to do the same. The message appears on the original file as well as on a copy exported with the claude-for-msft-365-install plugin's `export-addin-data.sh` script. It therefore says nothing about the copy and should not be read as corruption.